**Troubleshooting MCP Tasks: the server never returns a task**

**Symptom.** An MCP client sends `tools/call` for a slow operation and expects a task, the durable handle that the MCP Tasks extension provides for long-running work. No task arrives.

**Check 1: do both sides support the extension?** Tasks is not part of the core Model Context Protocol specification. It is an extension, specified in the modelcontextprotocol/ext-tasks GitHub repository, and it uses the standard extension negotiation mechanism. It works only with explicit opt-in from client and server alike, and host support differs from one client to another.

**Check 2: does the server advertise it?** The `server/discover` response should include this fragment:

```jsonc
"result": {
  "capabilities": {
    "extensions": {
      "io.modelcontextprotocol/tasks": {},
    },
  },
}
```

**Check 3: does this request declare it?** Client support is stated per request, inside `params._meta`:

```jsonc
"_meta": {
  "io.modelcontextprotocol/clientCapabilities": {
    "extensions": {
      "io.modelcontextprotocol/tasks": {},
    },
  },
}
```

If the declaration is missing, the server is behaving correctly. It is required to look for the extension in the client's per-request capabilities before it returns a `CreateTaskResult`, and it must never give a task to a client that has not declared support.

**Check 4: is anything actually wrong?** The server decides for each request whether to create a task, so a standard result is valid even when both sides have opted in. A supported request may yield the standard result or a `CreateTaskResult` carrying `resultType: "task"`, and the client has to handle whichever one arrives.